Aisha joined a payments team three weeks ago and must propose a new retry mechanism. She suspects someone debated this before, and she also dreads creating the follow-up work items by hand.

The `/architecture` skill in Anthropic's Engineering plugin addresses both worries, provided the right connectors, meaning linked outside tools, are in place. If a knowledge base is connected (the skill's placeholder is `~~knowledge base`), the skill tells Claude to search for prior ADRs, or Architecture Decision Records, and design docs, and to find relevant technical context. If a project tracker is connected (`~~project tracker`), it tells Claude to link to related epics and tickets and to create implementation tasks.

Each behavior depends on its own connector. With only a knowledge base connected, the search instructions apply to Aisha's request and the tracker instructions do not.